Importing the same export twice to regain attached files skipped for low disk space leaves duplicate sessions in Claude Desktop on third-party (3P), and removing either import costs data. Taking out the earlier one erases all the sessions it added, complete ones included. Taking out the later one erases the very copies that hold the recovered files. The user therefore leaves **Remove** alone for both entries under **Import history** in **Settings > Import & export**.